An analyst at a logistics firm kicks off a route-optimization run through a Model Context Protocol (MCP) server on Friday afternoon and asks the developer whether the answer can be collected on Monday.

The relevant design is tasks. SEP-1686, created on 2025-10-20, introduced the task primitive together with a task ID, which can be used to query both the state of a task and its results. There is a limit, though: querying works only up to a server-defined duration after the task has completed. Whether Monday is soon enough therefore depends on the duration the server defines, and the developer has to find that out before promising anything. The developer should also note that SEP-1686 records the experimental feature from the `2025-11-25` specification, and that the draft specification moves tasks to the `io.modelcontextprotocol/tasks` extension (SEP-2663).